**Q: Could someone show a working `main.tf` for EFS storage on Google Cloud, and say where the org ID comes from?**

For Enterprise Frontier Safeguards (EFS, in beta) on Claude models on Google Cloud (Google managed), save this Terraform file next to the `module` folder that holds the module from your Anthropic account team:

```hcl
module "anthropic_cms" {
  source           = "./module/cms-setup"
  project_id       = "BUCKET_PROJECT_ID"
  anthropic_org_id = "YOUR_ANTHROPIC_ORGANIZATION_ID"
  contents         = "records_transcripts_cases"

  buckets = {
    us = {
      name           = "YOUR_BUCKET_US"
      location       = "us-west3"
      endpoint_group = "us"
    }
  }
}

output "anthropic_enrollment" { value = module.anthropic_cms.enrollment }
```

Find the value for `anthropic_org_id` in the Claude Console's organization settings. The `buckets` map takes one entry for each region (group of endpoints) you chose, with its `name`, `location` and `endpoint_group`. This example covers only `us`.